Think of a recent task that had you moving between several tools, or piecing together a deliverable manually, or repeating the same chore week after week. What such tasks share is that their worth comes from actually doing them rather than only thinking about them. Tasks like these are strong candidates to delegate to Claude Cowork in the Claude desktop app.